# Annotated schema: preparing `get_weather` for strict tool use on Claude Sonnet 5.6

On Claude Sonnet 5, a Python SDK request could force this tool with `tool_choice={"type": "tool", "name": "get_weather"}`. For Claude Sonnet 5.6 the tool becomes strict, and its schema needs attention:

```json
{
  "type": "object",
  "properties": {
    "place": {
      "type": "object",
      "properties": {
        "city": { "type": "string" },
        "district": { "anyOf": [{ "type": "string" }, { "type": "null" }] }
      },
      "required": ["city", "district"],
      "additionalProperties": false
    }
  },
  "required": ["place"],
  "additionalProperties": false
}
```

**Two objects, two flags.** `additionalProperties: false` belongs on every object, so the nested `place` has it too. Strict tool use covers only a subset of JSON Schema, so check the remaining keywords.

**The null branch.** A question about Paris names no district. When a required value is absent from the text, Claude Sonnet 5.6 can invent it or fail to match the schema. The schema has to permit `null`, because a prompt request for `null` is not sufficient.

The request names the tool in the message:

```python
client.messages.create(
    model="claude-sonnet-5-6",
    max_tokens=1024,
    tools=[{**tool, "strict": True} for tool in tools],
    tool_choice={"type": "auto"},
    messages=[{"role": "user", "content": "What's the weather in Paris? Use the get_weather tool."}],
)
```

For production, add an effort level, leave room for thinking, and limit `strict` to the tools that need it. The MCP, computer use and browser use toolsets don't accept it. The model may also answer without a call.

**Response handling.** Fetch `city` and `district` by key, since fields might not keep the schema's order. If the app also requests structured JSON output from Claude Sonnet 5.6, take it from the final `text` block, because earlier ones can be incomplete. Wrap `client.messages.parse()` in error handling, since it can raise a JSON error in Python and in TypeScript.